Getting the key points of a large document from `claude-opus-5-6`, while making repeat requests on that document cheaper, takes a single Claude API call in TypeScript. The document text, held in `largeDocumentText`, becomes the system prompt, and the user turn asks for the summary. The first request is billed in full; later ones pay less for the cached portion. The setting behind that is automatic prompt caching, requested with `cache_control` on `client.messages.create`, where `client` is an `Anthropic` instance from `@anthropic-ai/sdk`.

```typescript
const response = await client.messages.create({ model: "claude-opus-5-6", max_tokens: 16000, cache_control: { type: "ephemeral" }, system: largeDocumentText, messages: [{ role: "user", content: "Summarize the key points" }] });
```